**We already have Claude deployed at our firm. I assume the "Advancing Claude for Financial Services" webinar is only for teams that haven't adopted AI yet, so I can skip it?**

That assumption is mistaken. Anthropic addresses the on-demand webinar "Advancing Claude for Financial Services" to two groups: people who are evaluating AI for their team, and people who are scaling existing deployments. A firm with Claude already in use falls in the second group. According to Anthropic, viewers in either situation will leave with practical insights on achieving measurable outcomes in four areas: deal execution, investment analysis, risk management, and operational efficiency.